**Tool records as the place to look after a pause**

A tool's own records show what session history can miss after an agent is paused on a self-hosted Claude Managed Agents server. MCP and custom tool calls that were already sent can finish, even when history lists them as interrupted. MCP tool listings can retry. Web searches and fetches can run and leave no entry in history. Custom tools add one more task: your application is able to start such a call even at `paused`, so stop the application as well.